The stakeholder-update skill in Anthropic's product-management plugin explains how to collect feedback at a stakeholder review or demo. It prefers a framed question: "What feedback do you have on X?" is better than "Any thoughts?" Feedback should be captured visibly, with a commitment either to address it or to explain why not. The presenter should also set expectations about what kind of feedback is actionable at the current stage.